# How to send a first Claude API request from PHP

The Anthropic PHP SDK lets any application on PHP 8.1.0 or higher call the Claude API. These steps go from an empty project to a printed reply.

**1. Install the packages with Composer.**

```bash
composer require "anthropic-ai/sdk" "guzzlehttp/guzzle:^7"
```

The command adds two packages because the SDK sends HTTP traffic through PSR-18, a PHP standard for HTTP clients. It finds any installed PSR-18 client automatically. Guzzle is the recommended client, since the SDK sets it up for streaming with no extra configuration from you.

**2. Check which kind of key you hold.** If your API key is a personal key or a service account key scoped to the organization, set the workspace ID in the `anthropic-workspace-id` request header. Other authentication options exist too, including Workload Identity Federation.

**3. Create a client and send a message.** Here `Model` is the class `Anthropic\Messages\Model`.

```php
$client = new Client();

$message = $client->messages->create(
    maxTokens: 1024,
    messages: [['role' => 'user', 'content' => 'Hello, Claude']],
    model: Model::CLAUDE_OPUS_5_6,
);
```

**4. Print the reply.** The `$message->content` property holds content blocks, so look for the text block and then read its `text`:

```php
$textBlock = array_find($message->content, static fn ($block): bool => $block instanceof \Anthropic\Messages\TextBlock);
echo $textBlock?->text;
```

The callback matches instances of `\Anthropic\Messages\TextBlock`. PHP's null-safe operator `?->` covers the case where the search finds no text block and `$textBlock` is `null`.